**How to send work to Claude Code from VS Code and answer its proposals**

These steps apply to Claude Code in VS Code from version 2.1.331 (November 23, 2026), which added the menu entries and changed the diff and permission behavior described here.

**Hand Claude the problem from where you see it.**

- In a notebook, choose "Add Cell to Chat" from the cell menu. The cell is attached with its outputs or its error.
- On an error or warning, pick the quick fix "Fix with Claude Code". The same command is on failed tests in the test peek and the Test Results view. It puts the problem into the chat box.
- In the Source Control view, right-click a changed file and choose "Add to Chat".
- For a file with merge conflicts, use "Resolve Merge Conflicts" in the editor title or on the Merge Changes group in Source Control.

**Accept a proposed diff.** A proposed diff shows Claude's version on the right side. Saving accepts it only after you click or type in that right side. A notification tells you when a save is refused, or when closing with Save applies nothing. A diff that comes from a terminal session opens without moving keyboard focus; answer it by clicking Accept or by using the terminal.

**Read the permission card before pressing a key.** When `allowManagedPermissionRulesOnly` is set and the card would offer an allow rule, it shows only Yes and No. On those cards, key 2 answers No.